A Claude Messages API request may need just two tools from a Model Context Protocol (MCP) calendar server, one loaded normally and one deferred, meaning its description isn't sent to the model initially. The beta MCP connector handles this in one toolset. Defaults disable and defer everything. The `search_events` entry overrides both options, while `list_events` overrides only `enabled` and so keeps `defer_loading: true`. The server's remaining tools stay off.

```json
{
  "type": "mcp_toolset",
  "mcp_server_name": "google-calendar-mcp",
  "default_config": {"enabled": false, "defer_loading": true},
  "configs": {
    "search_events": {"enabled": true, "defer_loading": false},
    "list_events": {"enabled": true}
  }
}
```

The result is a mixed `mcp_toolset`: an allowlist with per-tool configuration.